**Haven't picked a platform yet. Which API keeps my options open for cited answers?**

*I'm fairly new to Claude. Procurement will choose the vendor later, and I'd hate to build my document Q&A on something that only runs in some places.*

Build on the Messages API. It is the route for `search_result` blocks (passages from your own content, each with a source and title that Claude can cite) that is available on all seven listed platforms, with all models:

1. Claude API
2. Claude Platform on AWS
3. Amazon Bedrock
4. Amazon Bedrock (bedrock-runtime)
5. Microsoft Foundry
6. Claude Models on Google Cloud (Anthropic managed)
7. Claude Models on Google Cloud (Google managed)

Managed Agents, the other API that takes these blocks, is listed only for numbers 1, 2 and 6.